**Q: This looks contradictory. In one of the self-hosted sandbox demos in anthropics/claude-quickstarts, `ant apply` reports `Everything is up to date`, yet `start.sh` complains `no environment ID`. How can both be true?**

A: The two tools are looking in different places for `claude-lock.json`, the lockfile where `ant apply` records the IDs of the resources it creates. This happens when `ant apply` was first run from another directory, such as the repo root, so the lockfile lives there. Later `ant apply` runs walk up the directory tree, adopt that file, and find nothing to change. The demo scripts don't walk up: they only read the lockfile beside them. With none in the demo directory, `start.sh` has no environment ID to use.